A team finds a useful-looking Agent Skill whose source it doesn't trust and wants to roll it out. If the Skill is malicious, it could have Claude execute arbitrary code, reach sensitive files or send data outside the organization. The team should be as strict as it would be about new software on production systems, which means no deployment without a full audit.